Kenji works at a logistics company that manages Claude Code centrally. Chasing a glitch, he started `claude --safe-mode`, the flag that launches a session with customizations disabled. The company's ticketing server and its deployment skill were suddenly gone, though he hadn't installed either one himself and expected them to remain.

Safe mode disables some managed configuration along with personal customizations. Managed skills, managed `CLAUDE.md` files, and managed MCP servers are turned off. So are the skills, agents, commands, and MCP servers inside force-enabled plugins.

This matters for his diagnosis: if the glitch vanishes in safe mode, these organization-supplied items are among the things switched off, so they belong on his list of suspects. Other managed pieces stay active, including the policy in managed settings and the command, HTTP, prompt, and agent hooks set there.